One search, 6039 input tokens and 931 output tokens: a completed direct web search on the Claude Messages API could report those figures as `{"input_tokens": 6039, "output_tokens": 931, "server_tool_use": {"web_search_requests": 1}}` and close with `stop_reason: "end_turn"`. To see what was actually searched for, look in the response's content for this block:

```json
{
  "type": "server_tool_use",
  "id": "srvtoolu_01WYG3ziw53XMcoyKL4XcZmE",
  "name": "web_search",
  "input": {"query": "claude shannon birth date"}
}
```

The words sent to the search are the value of `input.query`.